**We swapped our EFS setup over to a new Cloud KMS key and bucket. I'm about to tidy up the old ones and pull the permissions. Any reason not to?**

Yes, hold off. With Enterprise Frontier Safeguards (EFS), in beta on Google Cloud's Agent Platform, Anthropic still needs the old key or bucket for data that is already stored. After you replace a key or bucket setting, the old resource has to keep working in Google Cloud, and the access that you granted has to stay in place. The same rule applies if you remove the setting or turn it off. To find out how long to wait, retrieve the project's data controls and read the `expires_at` time listed under `retired_keys` or `retired_buckets`.